Eleni Horvat manages the Claude apps gateway for a large engineering group. On busy mornings she wonders whether a single gateway replica (one running copy of the gateway) is taking on more work than it can pass along at once.

Each replica sends at most 256 requests upstream at the same time. Claude Code 2.1.274 made this limit visible in two places. A startup log line now shows the limit when a replica boots, so Eleni can confirm it from the logs. A warning also fires when a replica has more requests open than the 256 it sends upstream at once.

During her next busy morning, Eleni watches for that warning. If it appears, that replica is holding more than 256 open requests.